**Q: How much text can skill scanning handle in Claude Desktop? We have a skill with a lot of reference text.**

Just under 1 MB, if your model list qualifies. Claude Desktop v18.35363.2 (2026-12-04) changed skill scanning, controlled by the managed key `skillScanningEnabled`, so that it accepted just under 1 MB of text. That amount can be in one file or spread over several.

The larger size applies when `inferenceModels`, your configured list of models, has Claude Opus 5.5 or Claude Sonnet 5.5. It does not apply if that model's entry sets `supports1m` to `false`. When the model is listed under another name, it needs `behavesAs`. For a large skill, check those three things: the model is present, `supports1m` is not `false`, and any renamed model has `behavesAs`.